**Q: My mod's pane in Claude Code has a button, a multi-line note field, and another button. Will the arrow keys trap the user inside the note field?**

No. In the terminal, Up and Down move between the rows of a multi-line `Input`, meaning one with `rows` set to 2 or more. At the edges they leave the field: from the first row the user moves to the control before it, and from the last row to the control after it. In your layout, that means pressing Up on the top row reaches the first button, and pressing Down on the bottom row reaches the second. Tab also moves between controls such as `Button`, `Input`, and `Select`. Multi-line fields require Claude Code v2.1.301 or later.